**I've gone over the analysis, portfolio, and model tools in the BlackRock Advisor Center connector for Claude. What else is on its tool list?**

Six tools remain on the BlackRock Advisor Center listing in the Claude marketplace. Two have search names: `search_products` and `search_securities`. Another two have link in their names: `build_comparison_link` and `get_advisor_center_link`. The last two are `get_analysis_date` and `acknowledge_terms`. Added to the nine analysis tools, such as `analyze_risk` and `project_wealth`, and the nine portfolio and model tools, such as `create_portfolio` and `get_model`, these six bring the connector's listed total to 24 tools.